**Q: I'm new to Claude Code and noticed a built-in "privacy" mod. What is it for?**

A mod is a Claude Code plugin whose behaviour lives in a hooks module, and this one's code is in `mods/privacy` of the anthropics/claude-code repository. It deals with two email addresses the model can see. The context hands the model the signed-in account's address so it can identify the user, and tool output shows it git's address. The privacy mod keeps either one from going out as a client's identity, meaning the name a request gives for who is calling, such as a User-Agent. It also says who reads the account's address through `$.session.identity()`. It is meant as a courtesy against a well-meaning model, not a boundary.